**Returning images and navigation outcomes to Claude**

After a navigation, Claude reads a line giving the URL, page title and HTTP status, formatted as `Navigated to {url} — {title} (HTTP {status})`. After a screen capture or a zoom, it receives a single image block. If you write your own driver for the browser toolset, which is in beta in the Anthropic Python and TypeScript SDKs, you produce the first by having `navigate` return a `BetaBrowserNavigateResult`. You produce the second by having `screenshot` and `zoom` return a `BetaScreenshotResult`.